A product owner for a hotel booking system cares most about a handful of rules, such as how cancellations are charged. A developer says a test exists for each one, but some tests are marked as skipped.

The proof in the Code Modernization plugin for Claude Code, produced by `modernize-verify`, separates a test that exists from a test that ran. Each P0 business rule, meaning a critical rule, must be named by a test that executed and passed. A rule named only by a skipped or pending test is listed as "named, not run", so the owner can spot a cancellation rule that was never exercised.

One more label may appear in the result. A test folder that holds no code of its own is listed as tooling and gets no verdict.